**`id`, `name` and `input`: anatomy of a Claude API `tool_use` block**

A `tool_use` content block describes one call to a client tool. Its `id` uniquely identifies the block and is what the tool result is matched against later. Its `name` says which tool is being used, and its `input` is an object that conforms to that tool's `input_schema`. A response may hold one or several of these blocks, and its `stop_reason` is `tool_use`.

```json
{
  "type": "tool_use",
  "id": "toolu_01A09q90qw90lq917835lq9",
  "name": "get_weather",
  "input": { "location": "San Francisco, CA", "unit": "celsius" }
}
```